Several engineers on Hana's team say a company-provided plugin doesn't suit their work, yet Claude Code won't let them turn it off. It tells them the plugin `is required by your organization and can't be disabled here`. As team lead, Hana wants to know whom to ask and where the switch lives.

The setting is kept in claude.ai. For a plugin synced from claude.ai to Claude Code, an Owner of the claude.ai organization changes the required status on the plugins page in **Organization settings**:

```text
https://claude.ai/admin-settings/skills?tab=inventory
```

Hana should send the plugin's name to one of those Owners and ask for the change there. As long as the plugin is marked required, both `claude plugin disable` and the `/plugin` **Installed** tab refuse to disable it, and it stays enabled.